After announcing a new code-review plugin, an engineering manager at a games studio wants to see how many people actually set it up during launch week. He has been counting thumbs-up reactions on the announcement message. Get Plugin Usage, the Claude API endpoint `GET /v1/organizations/analytics/plugins`, answers this directly for a key with the `read:analytics` scope.

The field to read is `install_count`. It counts distinct users who installed the plugin on the requested day, so it measures people rather than install events. To cover the week, he sends `starting_date` and `ending_date`; in this date-range mode the value is recomputed as an exact distinct count across the window instead of being added up from per-day values. The field is a number or null, so his script has to handle a null.